`RTMS_STOP_REASON`, the Zoom RTMS enum of stop reasons, has a group of values for errors and connection failures. The RTMS data types reference in the Zoom plugin for Claude (anthropics/knowledge-work-plugins) explains that 24 means three keep-alive requests, the server's heartbeat pings, were missed.

```
10  STOP_BC_INTERNAL_EXCEPTION
11  STOP_BC_CONNECTION_TIMEOUT
12  STOP_BC_INSTANCE_CONNECTION_INTERRUPTED
13  STOP_BC_SIGNAL_CONNECTION_INTERRUPTED
14  STOP_BC_DATA_CONNECTION_INTERRUPTED
15  STOP_BC_SIGNAL_CONNECTION_CLOSED_ABNORMALLY
16  STOP_BC_DATA_CONNECTION_CLOSED_ABNORMALLY
17  STOP_BC_EXIT_SIGNAL
18  STOP_BC_AUTHENTICATION_FAILURE
19  STOP_BC_AWAIT_RECONNECTION_TIMEOUT
24  STOP_BC_KEEP_ALIVE_TIMEOUT
```